Custom table orders at a furniture workshop need the owner's sign-off, and the owner often answers hours later. The developer of the ordering agent fears that the clock runs for the whole afternoon.

In Claude Managed Agents (beta) with async tools, where the agent makes tool calls from short scripts and keeps working meanwhile, session runtime accrues while the session's status is `running`. A call that waits on the client, such as one that needs a `user.tool_confirmation` event, accrues no runtime once nothing else runs and the session is idle. Both conditions matter: other work can keep the session `running` during the owner's silence, and that time accrues. Waiting on the server side is different. When the agent does nothing but wait for a script or for a call that the server runs, runtime still accrues as long as the session is `running`.